A field sales director has ten minutes before a team meeting and wants to see at a glance which webinar registrants deserve attention, why, and what to do with each.

After scoring, List Mode in the Common Room plugin's prospect skill has Claude present the rows rated Strong first, with counts, in a table with these columns:

```
| Name / Company | Identifier | In CR? | Fit | Why | Proposed action |
```

The identifier for a row is its email, LinkedIn URL or domain, and CR stands for Common Room. Fit is scored as Strong, Possible, Poor or Unknown, and Claude names the one or two fields that decided each score. Because Strong rows lead the table, the director finds the best matches at the top.